Downloads from custom CI builds, build buckets and build deletion each have tools named for them in one mobile release integration. The download tools are `get_custom_ci_build_additional_file_download` and `get_custom_ci_build_artifact_download`, the bucket tools are `get_bucket_build`, `get_build_bucket` and `create_build_bucket`, and the deletion tool is `delete_build`. AI agents get these six tools from the Runway (runway.team) connector for Claude.